Keeping a reopened conversation identical to how it looked while it was running is a matter of using one code path for both cases. Anthropic's assistant-ui Managed Agents quickstart does this by passing replayed history and live-streamed events through the same pure function, whose input is the session's event log and whose output is assistant-ui's `ThreadMessageLike[]` message model. That function is the reducer in `lib/managed-agents/reducer.ts`.